Building and deploying support for `idp_hint=claude` on your authorization server doesn't by itself change what people see when they add your connector in Claude. Anthropic has to turn the option on for your listing, and you ask for that after testing it. Until then, in the beta for signing in with Claude, the dialog box that offers **Continue with Claude** stays off for that listing.